**Q: Which beta flags do I have to send when calling Claude with Skills, going by Anthropic's cookbook?**

Three beta headers are listed as required for Skills requests in the CLAUDE.md of the Skills cookbook (the `skills/` directory of anthropics/claude-cookbooks):

- `code-execution-2025-08-25`
- `files-api-2025-04-14`
- `skills-2025-10-02`

As their names indicate, they correspond to code execution, the Files API and Skills. The cookbook passes all three together in the `betas` parameter of the individual request:

```python
response = client.beta.messages.create(
    betas=["code-execution-2025-08-25", "files-api-2025-04-14", "skills-2025-10-02"],
    ...
)
```